Talking to every number in a business, in real time, is the purpose that one plugin on the Claude marketplace states for itself. The same listing sums the product up with the phrase "Your business financial brain." That plugin is Finaloop, and its marketplace page sits at claude.com/marketplace/plugins/plus-margins, where an "Add to Claude" link appears beneath the description.